Access to the Admin API, which includes the legacy Usage and Cost API, depends on the account type. Organizations on the claude.ai Team plan don't have it. An individual Claude Console account can't create an Admin API key and must first set up an organization on the Organization settings page at `platform.claude.com/settings/organization`. A company that already has a Claude Console organization can use the Admin API with that organization.